**What does the alts-brief skill do when a platform comes back with no positions for my client?**

It treats the empty result as an answer. The alts-brief skill, part of Anthropic's Claude for Financial Advisors plugin, prepares a brief on a client's alternative investments from platform reads. When a read returns the status `NOTHING FOUND`, the skill tells Claude not to build the position table and never to assemble an illustrative one in its place. Claude is instead told to say "no alts positions found for [client] in [platform]" and to name what the read searched. Naming the search lets the advisor tell a real absence of positions from a bad search.